A bakery owner asked for four designs promoting her sourdough, and during checking one turns out to show a placeholder instead of her bread. She wants to know whether the whole set has to be redone.

It doesn't. In Anthropic's small-business plugin, the canva-creator skill handles a broken design found at its Step 6 verification by having Claude regenerate just that one design with the correct `asset_id`, the ID of the uploaded image in Canva. Claude then exports it again and verifies it again. The batch is presented only once all four designs have permanent, verified previews, because a partial carousel with one broken image undermines the owner's trust in the good ones.

If the second attempt also fails, Claude asks the owner to choose: skip that design, swap the template, or try a different photo.